**Q: The agent runs arbitrary `bash` in its sandbox, and it has to hit our shipping provider's API. How do I give it the key in Claude Managed Agents without the raw value sitting in the container?**

Store the key as an `environment_variable` credential. That is the credential type meant for API keys a job uses against outside services. Inside the sandbox, the agent and its scripts see a placeholder only. The real value is substituted at egress, the point where the request leaves the sandbox.

The stored credential is write-only as well, so it can't be read back. Remember that the key doesn't grant network access: under `limited` networking, the shipping provider's host still has to be reachable, which means listing it in the environment's `allowed_hosts`.